Someone who forgets a key combination while working in Claude Docs can look it up without leaving the doc, because the product carries its own list of keyboard shortcuts. With focus somewhere inside the doc, a Windows user brings it up with Ctrl+/ and a Mac user with Cmd+/. The ? key is listed as another way to open it on either platform.